An investigative journalist once quoted a court decision from a website that had reposted it with a paragraph missing. For her next story, which involves rulings from several European courts, she wants the texts as the official bodies published them.

Legal Data Hunter, a legal research plugin in the Claude marketplace, states its sourcing rule in one line: "Authoritative primary sources only, no scraped web copy." Primary sources here are the legal documents themselves, and scraped copy is text harvested from web pages. The company says it takes documents directly from official registries, among them the Bundesgerichtshof, the European Court of Human Rights and Légifrance. That policy speaks to the problem she ran into before, and it is Legal Data Hunter's own statement about its database.